**Where to enter a group's per-member spending amount in Claude Enterprise**

To cap what each member of a group can spend per month, or to leave the group uncapped, an Owner, Primary Owner, or custom role with Billing set to "Can manage" opens Organization settings > Usage in the Claude Enterprise organization. Groups are listed under the "By group/tier" tab, each with a menu button on the right. The choice is between "Member limit" with an amount and "No member limit," confirmed with "Save." Anyone holding an individual limit keeps following it. The menu item that opens these options is "Edit limit."